**CMEK and Cowork monitoring**

Customer-managed encryption keys (CMEK) change what Cowork's OpenTelemetry monitoring delivers. With CMEK, Cowork sessions that run in the cloud send no monitoring events. An organization using CMEK should not expect its collector, the destination named in the **OTLP endpoint** field of **Organization settings > Data and privacy**, to receive anything from cloud sessions.